A graduate student wired up a Python script that asks Claude to tidy her thesis repository, and she prints everything the agent sends back. The console fills with differently shaped objects, and she cannot tell which ones matter.

What she is seeing is the message stream of the Claude Agent SDK. While the agent loop runs (Claude evaluates, calls tools, receives results, and repeats), the SDK yields typed messages, and each type shows which stage produced it. Five core types cover the whole lifecycle in both Python and TypeScript:

- `SystemMessage`: session lifecycle events
- `AssistantMessage`: one content block from Claude's response
- `UserMessage`: tool results, or input streamed mid-loop
- `StreamEvent`: raw streaming events, only when partial messages are enabled
- `ResultMessage`: the end of the loop, with final text, token usage, cost and session ID

Sorting her output by these five types gives her a readable log.